**Updating a CI job that queries Claude models with a beta**

Any automation that asks the `ant` CLI for models while sending a beta header needs a new command once the CLI is on Claude API version `2026-10-21`. Search the job for `ant models` lines that include `--beta`, because that command group no longer takes the flag. The working form is:

```bash
ant beta:models list --beta "$BETA"
```

`$BETA` here stands for the beta name being sent. The group to use for such calls is `ant beta:models`.